A long-running session with async tools may accept messages for a while and then return 400 for the next `user.message` event. In Claude Managed Agents (beta, header `managed-agents-2026-04-01`), one cause to check is whether the session has reached its budget. Two fixes exist: set a higher amount, or remove the budget. Budget amounts are in cents, which makes "500" equal to $5.